Ines runs infrastructure for a logistics company whose packaged services are scattered: some on Amazon's cloud, some on Google's, a few on Oracle's, and an older batch on servers in the company's own rack. She wants to know whether Claude can work with all of these through a single system.

Control Plane, a plugin listed on the Claude marketplace at claude.com/marketplace/plugins/controlplane, is aimed at that situation. Its tagline is "Deploy, scale, and debug cloud apps from one platform." According to its listing, Control Plane runs containerized apps across AWS, GCP, Azure, Oracle Cloud, and the user's own hardware as one platform. That list covers each place where Ines's containers run, including the machines her company owns. She can start from the "Add to Claude" link on the plugin's page.